**Which plugin sources go unscanned**

If a user adds a marketplace and installs a plugin from it, neither that plugin nor its bundled skills get reviewed by a scan. Plugins deployed through the organization plugins directory are left unscanned too, as are uploaded plugins on app versions older than 20.10192.0. These are gaps in skill scanning for Claude Desktop on third-party (3P). An administrator can narrow the first one by preventing users from adding marketplaces of their own.